**Q: After I approved an increase request, `spend_summary.amount` came back null. So this person has no cap at all?**

Only for the period that row reports. The `spend_summary` returned with a spend limit increase request in the Claude API's beta organization endpoints is a per-member row of the effective-limit report (`GET /spend_limits/effective`). Its `amount` is the member's effective limit, and `null` means that no limit applies for that row's `period`.

Each period resolves independently, so another period may still cap the member. A row with `"period": "daily"` and a null `amount` says nothing about whether a weekly or monthly limit applies. Always read `amount` together with `period`. When it isn't null, `amount` is an integer string in minor units (cents for USD).